**Briefing: Data retention and Claude Cowork scheduled task runs on Enterprise plans**

Anthropic's Claude changelog entry of December 8, 2026 announced a change for IT teams and administrators on Enterprise plans. Custom data retention periods, the lengths of time an organization chooses to keep its Claude data, now cover most Claude Cowork scheduled task runs. The word "most" is part of the announcement: coverage does not extend to every run, and Anthropic points readers to its Help Center for details on what is deleted.

Two settings determine how long a covered run is kept. The first is the chat retention period, which governs these runs by default. The second is the retention period for all data, which takes over whenever it is shorter than the chat period. A covered run is therefore kept for whichever of the two periods is shorter.

Control over these periods rests with two roles. Owners and Primary Owners can set either the chat retention period or the retention period for all data, and they do so in Organization settings > Data and Privacy.

Deletion is permanent and reaches beyond the run itself. After the retention period of a covered run ends, the run is removed together with its transcripts and its workspace files. The period is counted from the last activity on each individual run, so every covered run has its own deletion timing.